December 17, 2026 is the end date that Anthropic announced for an admin setting that keeps idle sessions in Claude Desktop on third-party clouds. The announcement came on November 3, 2026, as a Claude changelog entry labeled Deprecated, about six weeks before the cutoff. The setting being retired is called Suspend session deletion, and its configuration key is `sessionRetentionHold`.